A possible preference for the house style is the caveat Anthropic attaches to the grading of its research-agent scores in its guidance on cost and intelligence. The grader applying the rubrics was an Anthropic model, Claude Opus 4.6, whereas the benchmark's original setup relies on another judge. The rubric protocol itself was the benchmark's own. The benchmark in question is DeepResearch Bench II, and the scores Anthropic reports on it, such as 62.5% for Claude Fable 5.1 at `high` effort on 44 tasks, cannot be ranked against leaderboard entries.